**Q: One of my MCP tools takes screenshots. I always understood MCP results through the Claude API to be text only, so is that tool useless here?**

Results are not limited to text. Getting images from MCP tools is one of the features of the MCP connector, and charts and screenshots are both examples of such images. A screenshot tool therefore fits.

The connector is the beta Messages API feature that reaches remote Model Context Protocol (MCP) servers without an MCP client. The server hosting your screenshot tool has to meet the connector's usual condition of being publicly exposed through HTTP, because a local STDIO server cannot be connected directly.